"A guide to cost visibility and control in Claude" is an article that Anthropic published on August 4, 2026. It explains how IT admins can use the controls available at that date to see and manage what Claude costs, and it adds best practices for deciding where to spend. Its central recommendation on measurement is to treat AI's cost-per-outcome as the primary metric of value, in place of token consumption.